**Why the error panel stays empty when a build fails**

Tomasz made a dashboard for a build-fixing agent that uses the TypeScript Agent SDK. It has one panel for normal output and a red panel for errors. The compiler clearly fails, yet the red panel is blank and the error text appears in the normal panel, mixed in with progress lines.

This is how the `Bash` tool's result, `BashOutput`, is laid out. Its `stdout` field carries the command's stdout and stderr merged into one interleaved stream. Its `stderr` field does not hold the command's stderr. It carries notices the tool itself adds, such as a shell working-directory reset. An empty `stderr` therefore says nothing about whether the command printed errors. Tomasz reads compiler messages from `stdout` and relabels the second panel.

```typescript
import type { BashOutput } from "@anthropic-ai/claude-agent-sdk/sdk-tools";

function panels(out: BashOutput) {
  return { commandOutput: out.stdout, toolNotices: out.stderr };
}
```